**Our dashboard prints the advisor's advice for an agent on `claude-opus-4-8`. We're about to upgrade the agent's model in Claude Managed Agents. Will that panel keep working?**

That depends on the target model. In the Managed Agents beta, agents on these models can pair only with redacted advisors:

- Claude Opus 5 and later
- Claude Sonnet 5.5 and later
- Claude Fable 5.2 and Claude Fable 5.1
- Claude Mythos 5.2 and Claude Mythos 5.1

A redacted advisor is one whose advice the agent reads server-side while the client sees `[{"type": "redacted"}]`. If you move to any model on that list, client-readable advice is not available, and the panel will have no text to print. A plaintext advisor such as `claude-opus-4-8` is valid only while the agent's own model is `claude-opus-4-8` or below.